# Design note: deadlines for MCP elicitation answers in Claude

**Context.** A remote Model Context Protocol (MCP) server on specification version 2026-07-28 uses elicitation, asking the person for input through a form or link during a tool call. The server sends `requestState` with its `input_required` result and must decide how long an answer stays valid.

**Chat conversations.** The planning figure is 90 seconds for the person to respond. Once time runs out, Claude withdraws the request, and the server receives either `cancel` or no second call at all. The real ceiling varies between conversations, from about 90 seconds up to a little under four minutes. Some conversations time each answer. Others time the whole tool call from the moment it starts, or enforce both kinds of limit.

**Claude Code on the web (claude.ai/code).** The planning figure is shorter: 60 seconds, measured from the start of the tool call and shared by every request in that call. Claude can wait longer than that here too.

**Constraint.** The server can't tell which of the chat limits is in force for a given call.

**Decisions.**

1. Send requests early in the tool call. Where the clock covers the whole call, time spent before asking is time the person loses.
2. Size each request so that it can be answered within the short figures, 90 seconds in chat and 60 seconds in total in Claude Code on the web.
3. Accept an answer and its `requestState` for at least four minutes after the request goes out. Expiring state at 60 or 90 seconds would reject answers that Claude was still willing to deliver.
4. Handle both endings of a withdrawn request. After `cancel`, return an ordinary result that says the request wasn't answered, so that Claude can tell the person. Also allow for the second call never arriving.